Marcus, a sales analyst, builds his quarterly territory review by asking Claude one question, pasting the answer into a document, and asking the next question. After thirty rounds he has done most of the assembly himself.

That pattern is how a Claude chat works: the user and Claude collaborate, prompting back and forth toward an answer together. Claude Cowork, available on paid Claude plans, works by delegation. The user describes a task, provides context and tools, defines what good looks like, and comes back to finished work.

For the territory review, Marcus writes one brief in Claude Cowork. He describes the review he needs, supplies his spreadsheets and the connectors his organization has enabled, and states the standard: two pages per region, a summary table up front. Because the spreadsheets are local files, he uses the Claude Desktop app. He then returns to a completed document.